An observability engineer wrote a Claude Code mod that reacts whenever a telemetry record is about to be written, and `claude plugin validate` rejects it. The hook was registered with only an event name and a function.

The event is the right one: `telemetry.log` fires when a telemetry record is about to be logged. What's missing is a filter. In a mod, a telemetry hook has to be registered with `{ to: 'collector' }` as the filter, passed between the event name and the hook:

```js
export function register(on, options) {
  on('telemetry.log', { to: 'collector' }, hook);
}
```

Here `hook` stands for the engineer's own function. A mod whose telemetry hook lacks this filter fails `claude plugin validate`, so the engineer adds it and runs the validation again.